Olga is designing a database table to mirror her insurance brokerage's Plugin collections from Claude Enterprise. She needs to know what identifies each row and whether her sync job must watch for renames.

List Plugin Marketplaces (`GET /v1/organizations/plugin_marketplaces`) returns `BetaPluginMarketplace` objects in its `data` array. In each one, `type` is always `plugin_marketplace`, `id` is prefixed `marketplace_`, and `created_at` is an RFC 3339 timestamp. `owner` is the organization, or the member whose personal marketplace it is. `name` is fixed for the marketplace's lifetime, so Olga needs no rename handling. An excerpt:

```json
{
  "id": "marketplace_01HxQ3v9KpZ2mTn8RwLc4Ys7",
  "created_at": "2026-03-14T09:26:53.589793Z",
  "name": "engineering-tools",
  "owner": {
    "type": "organization"
  },
  "type": "plugin_marketplace"
}
```

The call is in the Plugins API, which only Claude Enterprise organizations without HIPAA readiness enabled can use.